By the end of winter, a ski-resort concierge agent on Claude Managed Agents has stored the same lift-pass tip four times and still remembers a shuttle timetable that was replaced in January. Useful patterns from hundreds of guest conversations never reached its notes. The developer is about to write a cleanup script.

Dreams address this. They became available for Claude Managed Agents as a research preview on May 6, 2026. A dream reads an existing memory store, where the agent's memory is kept, alongside past session transcripts. It produces a reorganized output memory store in which duplicates are merged, stale entries are replaced and new insights are surfaced.

For the concierge, the inputs are its memory store and the season's transcripts. Access had to be requested at https://claude.com/form/claude-managed-agents, and dream endpoints were gated by the `dreaming-2026-04-21` beta header.